**Feasibility reply: which items on the wish list can we build?**

Hi Priya,

I checked your feature list against async tools in the Claude Messages API. As a reminder, async calls can stay open after Claude's turn. We send running results (still in progress) and late results (delivered later), and Claude can call a wait tool.

**Two items are out.** Batch processing isn't available: a request in a batch that includes the wait tool or `status` ends as `errored`. The SDK tool runner isn't available either, so we write the loop ourselves against the Messages API.

**One depends on our organization.** Inference hooks are offered only to Claude Enterprise organizations.

**Several work with limits.** Message threads and server-side fallback fall into this group. So do server tools, the MCP connector and programmatic tool calling, which can be in the request although their own calls can't be async.

**Three are supported, with notes.**

- Adding or withdrawing a tool mid-conversation is supported, with its own rules for the tool that changes.
- The advisor tool is supported. Once the request carries the wait tool, a running result or a late result, the advisor's `model` has to support async tools, or we get a 400 error.
- Forcing tool use works where the model and the thinking setting allow it. You wanted this to guarantee that a search starts on the first turn, but a forced choice can land on the wait tool, so our loop needs to handle that outcome.

I suggest we move the nightly bulk run to ordinary Messages requests and confirm the advisor model before we estimate.

Tomás